A community radio station generates show notes with Claude. Its volunteer developer found an example request that names backup models in one extra field and hopes to paste it into the station's Azure setup, deleting the hand-written code that switches models.

That field is the `fallbacks` parameter, which provides server-side fallback. Claude in Microsoft Foundry does not support it, whether the deployment is hosted on Azure or on Anthropic. On Foundry, the replacement is the client-side fallback pattern, in which the application handles fallback itself.

The station's switching code therefore stays in the application, and `fallbacks` stays out of the request. Foundry calls address deployments, so any backup model needs its own deployment in a Foundry resource, and the code passes that deployment's name in the `model` parameter.